**Chat file endpoints (Compliance API)**

Get file metadata, Download file content and Delete file are three endpoints in Anthropic's Compliance API for a file referenced in chat messages:

```
GET    /v1/compliance/apps/chats/files/{claude_file_id}
GET    /v1/compliance/apps/chats/files/{claude_file_id}/content
DELETE /v1/compliance/apps/chats/files/{claude_file_id}
```

The first retrieves the file's metadata without downloading its content. The second, its sibling `/content` endpoint, downloads the binary content. The third permanently deletes the file, a destructive operation that cannot be undone.